**Model training that blocks a notebook helper**

Yusuf's data-science helper launches training scripts through the bash tool, and each script occupies it for ten minutes. He wants to reply "started" immediately and deliver the metrics afterward.

The Claude API supports that pattern through async tools: a first `tool_result` with `"status": "running"`, then a late result for the same call. Calls to Anthropic-schema client tools, such as the bash, text editor, memory, and computer use tools, can't be async, however. Slow commands need a custom tool of their own:

```json
{
  "name": "train_model",
  "description": "Run a training script. A run takes minutes.",
  "input_schema": {
    "type": "object",
    "properties": { "script": { "type": "string" } },
    "required": ["script"]
  }
}
```

Yusuf puts this definition in `tools` beside the wait tool, `{"type": "wait_20261101", "name": "wait"}`, which lets Claude wait for the result. He also needs a model that supports async tools and his own tool loop.